**Two of us chose Developer in the Claude Console on Claude Platform on AWS, yet my colleague can manage things on the Agents page that I can't. Shouldn't the same role mean the same access?**

Not on every page. Claude Platform on AWS has two Claude Console roles. **Admin** grants access to all Console pages and settings available for Claude Platform on AWS. **Developer** grants read access to usage, cost, and rate limit information.

On pages such as **Workspaces**, **Agents**, and **Credential vaults**, the role isn't the whole story: what either role can view and manage depends on the IAM policies of the principal (the AWS identity) that signed in. Compare your IAM policies with your colleague's. The same dependency applies to someone signed in as Admin.